**`rbac_role_not_found`**

`rbac_role_not_found` is an error code of Get RBAC Role, the Claude API endpoint at `GET /v1/organizations/rbac_roles/{rbac_role_id}` that retrieves a role-based access control (RBAC) Role by its ID. It comes with HTTP status 404 and is the only specific code of this endpoint with that status. The code is found in the response body as the value of `error.details.error_code`. The endpoint is limited to Claude Enterprise organizations.